**My rollback plan for Claude IP allowlist edits is simple: save the old list, and POST it again if things break. Anything wrong with that?**

It has two gaps. First, a removed range that is over the allowlist limits can't be added back, so the old list may not be restorable. Second, you need a way back in if a bad write blocks you.

Before your first write with the beta Admin API (header `anthropic-beta: admin-ip-allowlist-2026-10-22`), read the list and check `enforcement.admin_access`. While the allowlist is on, its `type` shows where admins or owners can open the settings page to fix the list. `listed_addresses_only` means only from a listed address. `any_address` means from anywhere, if the page is available to your organization, so test that from outside the list before relying on it.